Anthropic's "show the model elapsed time" technique for agents on the Claude API consists of two changes to the prompt. The first is a sentence: "Time matters here: do not spend time that can be avoided, and the earlier a correct result is obtained, the better." The second is a clock, a short marker such as `[elapsed 252s]` that reports how many seconds have passed. Anthropic measured the pair together on Claude Opus 5.5 as a tradeoff that exchanges some score for less time and cost.